A team lead at a logistics company has one agent written in Python and a second one planned in TypeScript. The Python agent already saves its conversation history to S3 and Redis through code copied from the Claude Agent SDK for Python examples, and she wonders whether the TypeScript developers must design their storage code from nothing.

They have a starting point. Those examples are reference implementations of `SessionStore`, the protocol for mirroring session transcripts to a backend, and two of them have TypeScript counterparts. The Python S3 adapter mirrors the S3 reference adapter under `examples/session-stores/s3/` in the `anthropics/claude-agent-sdk-typescript` repository. The Python Redis adapter mirrors the TypeScript SDK's `RedisSessionStore` reference implementation.

The Python adapters exist to validate the interface, and they are neither packaged nor maintained as production code. Postgres needs more care, because its reference schema differs between the two SDKs.